**Exit code but no readable stdout from Claude's code run** *Chatty question, sorry. I log what Claude's code printed, using the Anthropic Go SDK. For `CodeExecutionToolResultBlock` I assumed the fields match the bash result block exactly, yet sometimes I have nothing to print. What differs?*

The match is close but has one gap. `CodeExecutionToolResultBlock` has the same `Content.Stderr` and `Content.ReturnCode` as `BashCodeExecutionToolResultBlock`. `Content.Stdout` is there too, unless the result is encrypted. An encrypted result has the type `encrypted_code_execution_result` and no readable stdout, so log the exit code and stderr for it.

```go
case anthropic.CodeExecutionToolResultBlock:
    switch b.Content.Type {
    case "code_execution_result":
        fmt.Println("stdout:", b.Content.Stdout, "exit:", b.Content.ReturnCode)
    case "encrypted_code_execution_result":
        fmt.Println("exit:", b.Content.ReturnCode, "stderr:", b.Content.Stderr)
    default:
        fmt.Println("error:", b.Content.ErrorCode)
    }
```